**Q: We run a big job through the Claude API that has to be done by a set time. I've been timing single requests one after another on my laptop. Is that the right approach?**

It misses the number you need. For a job with a finish time, the wait that usually matters is the whole job's wall-clock time, meaning the elapsed time from start to finish, at production's concurrency. Concurrency here is how many requests the job runs at once.

Timing individual requests in sequence differs on both counts: it measures single calls instead of the job, and it runs them one at a time instead of at production's level. The `/claude-api latency-optimize` workflow states whole-job wall-clock time at production's concurrency as its default for this kind of application.